**`Couldn’t connect to <host>` and `Connection failed` in Claude Desktop**

`Couldn’t connect to <host>` is an SSH error title in Claude Desktop, where `<host>` stands for the machine's name. When no more specific troubleshooting entry matches, the error's content decides the next step. If it mentions a host key (the key a machine presents when you connect), treat it as a changed or untrusted host key problem. If it doesn't, try the connection by running `ssh` in a terminal on your computer. The terminal test is also the next step for `Connection failed:` with a short reason, and for a bare `Connection failed`.